Before a subagent is turned into a skill and tools in the main agent, four things in the existing prompts are worth writing down. A prompt may hold hard limits that belong in tools, a persona that should be dropped, instructions about other agents, or router rules that conflict. Anthropic's single-agent-loop-kit collects these for its fold step, prompt by prompt, under the heading Prompt notes in the "Single loop plan" template, `skill/templates/PLAN.md`.